**Briefing: email, template, task, credit and activity tools in Seamless for Claude**

*What Seamless is.* The Claude marketplace on claude.com carries a plugin called Seamless, whose tagline reads "Find leads and automate outreach." According to that listing, Seamless.ai brings together three activities for B2B (business-to-business) companies: prospecting, outreach, and campaign management. The same listing presents the plugin as a way of running a user's entire sales pipeline inside Claude. That description is the listing's own claim about the product.

*Email drafts.* Two of the plugin's listed tools are named for email drafts. They are `create_email_draft` and `get_email_draft`.

*Templates.* For templates, the Seamless listing shows a create and delete pair, `create_template` and `delete_template`.

*Tasks.* Three tool names refer to tasks. Alongside `create_task` and `delete_task`, the listing includes `execute_task_action`, so tasks have create, delete and execute tools listed.

*Credits and activity.* The plugin's tool list also contains `get_credits` and `get_activity_feed`. Both begin with "get," as does `get_email_draft`.

*Quick lookup.* A sales user scanning the Seamless listing for a tool about a drafted email will find the two names ending in `email_draft`, and one looking for templates will find the two ending in `template`. The three names containing `task` refer to tasks. For credits the name is `get_credits`, and for the activity feed it is `get_activity_feed`.